**The identity provider object for Claude Desktop on 3P has a dozen fields. Do I really have to fill in all of them?**

No. Of the 12 child attributes of `inferenceIdpOidc` (the OpenID Connect identity provider key, available since version 2.7032.0), only `clientId` is marked required. It is a string holding the OAuth client ID of the desktop app registration at your identity provider. That registration is a public client that uses PKCE.

In practice the app also needs to know where your provider is, so set `issuer`, or set `authorizationUrl` and `tokenUrl` in its place. The object is used when `inferenceCredentialKind` is `external-idp`.